A launcher script named in `CLAUDE_CODE_PROCESS_WRAPPER`, the variable that routes Claude Code's own processes through a corporate launcher, sees its arguments in a fixed order. The arguments written after its path in the value arrive first, and the Claude Code command follows them. With the value `/opt/corp/launcher --profile cc`, `$1` is `--profile` and `$2` is `cc`. The script must drop these leading arguments, for example with `shift`, before it runs `exec "$@"`, and it must pass the rest along unchanged. The variable requires Claude Code v2.1.208 or later and has no effect on Windows.